**Q: Any concrete example of getting unstuck in the bio-research plugin's decision-tree skill?**

Decision Tree Navigation, in Anthropic's bio-research plugin, illustrates its method with a genetic screen that hits a wall. Instead of endless troubleshooting, it proposes three alternatives. The first is to redo the computational analysis with a larger genome dataset. The second is to use AlphaFold models to search for similar folds. The third is to print and test a larger candidate set, on the grounds that DNA synthesis is cheaper now. The example matches the skill's framework for branch points, which asks what is newly possible and calls for generating 3 alternatives before deciding.